**`new_checksum` and `previous_checksum` for onboarding guide activities**

On the `claude_code_team_onboarding_guide_updated` activity in the Claude Compliance API feed (`GET /v1/compliance/activities`), `new_checksum` is the checksum of the Claude Code team onboarding guide's content after the change. It is null when the guide was deleted. `previous_checksum` is the checksum of the content before the change, and it is null when the guide did not exist. Both fields are optional strings.